December 8, 2026 was the date Anthropic gave for one model to drop out of the model selector for people on Free, Pro, Max, and Ultra plans. The change covered both chat and Claude Cowork, and it reached the Claude Desktop and Claude Mobile apps too. It left out the Claude API, Claude Code, and the Team and Enterprise plans. The departing model was Claude Sonnet 4.6, according to the "Deprecated" entry that Anthropic posted to the claude.com changelog on November 24, 2026.